Dana, a hobbyist beekeeper learning Python, ran a note-saving chatbot example, saw "Note saved successfully!" and then searched her laptop for the note. Nothing was there.

That is expected with the Claude Cookbook recipe on Pydantic and tool use (April 12, 2024), which uses the Anthropic Python SDK and `claude-opus-5-5`. Its `save_note` tool is client-side: Claude requests the call through the Claude API, and the developer's own function does the work. The recipe's function is a dummy that only prints a line:

```python
def save_note(note: str, author: dict, priority: int = 3, is_public: bool = False) -> None:
    print("Note saved successfully!")
```

For her hive notes to be stored somewhere, Dana has to implement this function herself, replacing the `print` call with code that writes the note text, author dictionary, priority and visibility flag to storage of her choice.